**I thought I had to push my plugin to a repo before Claude Code could load it. Committing every little tweak is getting old. Any shortcut?**

A repository isn't needed for trying it out. Claude Code, Anthropic's command-line coding tool, has a flag for this:

```bash
claude --plugin-dir
```

Using `--plugin-dir` starts Claude Code with your plugin loaded from a local folder, which lets you exercise its skills and commands before the plugin is in any repository. This tries the plugin in Claude Code. Because chat, Cowork, and Claude Code load different parts of a plugin, also test on claude.ai and in Cowork before you publish.